The team behind a horror-themed text adventure wants to read what a player typed and what the game answered in a flagged exchange. The team lead would also like a record of each time a teammate opens one.

On Claude Models on Google Cloud (Anthropic managed), the Safety Cases API returns the prompts and responses of flagged messages through this route:

```
GET /v1/compliance/review/items/{id}
```

The caller needs `complianceReviewItems.get`. This permission reaches every workspace in the organization, and `roles/claude.admin` is the one predefined Google Cloud IAM role that has it. A caller without it gets HTTP 403.

The record takes an extra step. Google Cloud writes these reads to Data Access logs, an audit log type that is off by default, so the lead turns Data Access logs on before teammates start opening items.